**Credential-minting permissions without a service account**

`iam.serviceAccounts.getAccessToken`, `iam.serviceAccounts.signJwt`, and service account key creation are examples of Google Cloud permissions that mint credentials. In a Claude Tag Google Cloud identity connection without a service account, where roles go directly to the federated identity, none of the permissions in this class should be granted, because Claude could then obtain a Google credential that works outside Claude. The other form of the connection, in which Claude acts as a dedicated service account, grants one such permission on purpose, on one service account.